**Q: Quick check: the $1,000 Claude Enterprise activation credits from June 2026 went into a shared pot the whole organization could spend, right?**

No. Anthropic's Claude Enterprise per-seat activation credits, announced June 2, 2026 for eligible new users on usage-based Claude Enterprise plans, were tied to the person who received them. Each $1,000 paid only for that user's own Claude Code and Claude Cowork usage, so a colleague's usage could not draw on it, and neither could usage outside those two products. The credits also came first in the billing order: they were spent before metered billing applied to that user's Claude Code and Cowork activity.